**Moving an issue to In Progress from Claude Code**

Marking a Linear issue as In Progress can be done with a sentence typed into Claude Code that names the issue and the new status. A sample request, with ABC-123 standing in as the issue ID, reads "update the status of issue ABC-123 to In Progress". This example comes from the marketplace listing for the Linear plugin, which carries out such status changes in Linear.